A software vendor sells a chat assistant to car dealerships, and each dealer group hosts it on its own stack. One feature orders a trade-in valuation that takes several minutes, and the assistant freezes until it returns. The Python prototype has a fix, but the customers run Java, PHP and Go.

That fix is async tools on the Claude Messages API. The application answers the slow call at once with a `tool_result` block whose `status` is `"running"`, and it sends a second `tool_result` for the same call when the valuation is ready. Two pieces are required: the `status` field, and the wait tool (type `wait_20261101`) declared in `tools`.

Neither piece is limited to Python. The TypeScript, C#, Go, Java, PHP, Ruby and Rust SDKs support both, so every dealer group can keep its language. The valuation tool's definition stays unchanged, and async tools need no beta header of their own.